A permission rule can outlast the current session when a Python Agent SDK callback passes a CLI suggestion back in `updated_permissions`. Bash prompts may come with a `PermissionUpdate` aimed at the `localSettings` destination, and returning it saves the rule in `.claude/settings.local.json`, so it remains in later sessions.

```python
async def can_use_tool(tool_name, input_data, context):
    keep = [s for s in context.suggestions if s.destination == "localSettings"]
    return PermissionResultAllow(updated_permissions=keep)
```

The CLI's proposals arrive as a `list[PermissionUpdate]` in the `suggestions` field of `ToolPermissionContext`, the callback's third argument.